**`CMA_with_mongodb_atlas.ipynb` and `MONGO_URI`**

`CMA_with_mongodb_atlas.ipynb` is the MongoDB cookbook for Claude Managed Agents, Anthropic's hosted agent runtime, in the `managed_agents` directory of anthropics/claude-cookbooks. It shows three ways to connect MongoDB to an agent, four retrieval patterns, and a human-in-the-loop fraud-review agent. Running it takes one setting beyond `ANTHROPIC_API_KEY`: the variable `MONGO_URI` must hold a MongoDB Atlas SRV connection string. An M0 free cluster works for this.